Planning a multimodal ML pipeline in Pixeltable means working out a schema: which tables, views, computed columns, indexes, and user-defined functions (UDFs) it will contain. Within the Pixeltable plugin from the Claude marketplace on claude.com, the specialist agent that does this schema design and maps out those pieces is the Pipeline Architect.